# Worked example: a nightly `claude -p` job after an upgrade

A team runs Claude Code every night with `claude -p` on a self-hosted Linux runner. They move to version 2.1.361 (January 6, 2027) and go through what differs.

The setup script runs `claude install`. That command was changed on Linux, Windows and macOS to put `~/.local/share/claude/bin` on `PATH` so that `claude` works in a new terminal. This runner sets its own `PATH`, so the script opts out with `CLAUDE_CODE_INSTALL_SKIP_PATH=1`.

The first run prints a warning that a plugin's pre-approved tools are off. The runner uses a copied config folder, and in such sessions 2.1.361 may turn off those tools for some plugins. The team reinstalls the plugin on the runner's host (updating it would also work) and restarts the runner.

The second run refuses an action that their `PermissionRequest` hook used to answer. The ask rule sits at a settings level above the hook's. The release limited these hooks to ask rules and `PreToolUse` hooks from their own level or below; beyond that a user is asked, or `claude -p` refuses.

A download then fails. The team finds the site in `permission_denials`, where `claude -p` began listing what the sandbox blocked.

Last, they check for a fallback model. When a safeguard flags a message, Claude Code was changed to switch to the fallback at once in most cases, without first asking the same model again. With no fallback, the turn ends.